The sample values a colleague shared say `cma-onprem`, but the cluster running a solar installer's permit-lookup agent doesn't keep the old object names. Its developer wonders whether the gateway lines can be left out entirely.

They can't. This self-hosted Claude Managed Agents deployment on Kubernetes was first installed at 0.15.0 or earlier, when `cma-onprem` stood where later releases use `cma-server`. For such a deployment, every sandbox values file that sets `egress.mode: gateway`, which selects the egress gateway, must name both of the server's Services, or `helm upgrade` fails. The server values file here has `earlierNames: false`, so the correct names are the newer ones:

```yaml
egress:
  gateway:
    serverService: cma-server
    serverEgressService: cma-server-egress
```

The colleague's `cma-onprem` and `cma-onprem-egress` values belong to deployments with `earlierNames: true`.